Bad input to a function that Claude calls should be caught and reported as an error, and argument names should say plainly what they hold. These are best practices for writing Python tool functions for Claude on Amazon Bedrock. A weather lookup, for instance, can refuse an empty location with a `ValueError` before returning a weather API response as JSON:

```python
def get_weather(location):
    if not location:
        raise ValueError("a location is required")
    # return the weather API response as JSON
```

The Claude with Amazon Bedrock course shows this pattern in a tool function named `get_weather`.